`system_actor` became the recorded actor on certain memory activities in the Claude Compliance API Activity Feed on September 28, 2026. It applied to activities from Anthropic's bulk migration off the legacy memory experience, and its `service` was `memory-migration`. Before the change, such activities had a `user_actor` for the user who owns the memory. Activities already in the feed were not relabeled.